**We already set `disabled_features='skills.authoring'` in our Claude for Office manifest. As far as I can tell `access_policies` is the same switch written as JSON. Am I missing something?**

You are missing the conditional part. `disabled_features` is a single flat list, so a feature is either on or off for everyone. `access_policies`, the add-in's list of allow/deny statements, has that same off switch and adds three things. It can turn a feature off only on certain documents, by adding a `resource` such as a sensitivity label. It can run as an allowlist, turning a feature off except for approved documents, with `"effect": "allow"`. And it can attribute a block in UI copy and telemetry through a per-statement `description` and source, where `disabled_features` offers only limited attribution.